# Design note: control boundaries that moved in Claude Code, April to May 2026

Four changes altered what Claude Code prompts for, enforces, rewrites and deletes.

**Prompts.** The `--dangerously-skip-permissions` flag suppresses permission prompts, but some paths had remained protected. That set shrank in two steps. Version 2.1.121 (April 28, 2026) removed the prompt for writes to `.claude/skills/`, `.claude/agents/` and `.claude/commands/`. Version 2.1.126 (May 1, 2026) extended the bypass to `.claude/`, `.git/`, `.vscode/`, shell config files and other previously protected paths. One exception was kept as a safety net: catastrophic removal commands continued to prompt.

**Managed policy.** Managed settings can come from more than one source, and the sources have a priority order. A security bug caused `allowManagedDomainsOnly` and `allowManagedReadPathsOnly` to be ignored whenever a higher-priority source had no `sandbox` block. Version 2.1.126 fixed it. A design that depends on either setting should treat that release as its minimum.

**Tool output.** A PostToolUse hook runs after a tool call. Replacing the tool's output through `hookSpecificOutput.updatedToolOutput` had been possible only for MCP tools, meaning tools supplied by Model Context Protocol servers. Version 2.1.121 opened that field to all tools.

**Stored state.** Version 2.1.126 introduced `claude project purge [path]`, a single command that deletes a project's transcripts, tasks, file history and config entry. It shipped with four options: `--dry-run`, `-y/--yes`, `-i/--interactive` and `--all`. Since file history and transcripts are among the deleted items, any runbook that uses the command should place it after work that depends on them.